**Troubleshooting the Claude Cookbook "Tool evaluation" notebook**

These entries apply to the Python notebook published September 10, 2025, which tests tools through the Anthropic SDK.

**A task's Summary or Feedback reads "N/A".** The per-task template, `TASK_TEMPLATE`, is filled with `result["summary"] or "N/A"` and `result["feedback"] or "N/A"`. The placeholder means that no content was extracted from the agent's `<summary>` or `<feedback>` tags. The rest of the block still appears: prompt, ground truth response, actual response, the ✅ or ❌ mark, duration and the JSON dump of tool call metrics.

**An invalid expression produced no exception.** The example `calculator` function handles its own failures:

```python
try:
    result = eval(expression, {"__builtins__": {}}, {})  # demonstration only
    return str(result)
except Exception as e:
    return f"Error: {str(e)}"
```

A bad expression therefore yields an ordinary string starting with `Error:`, which goes back to Claude as the tool result. A valid one yields the value converted by `str(result)`. This `eval` is not meant for production, where a math expression parser is the safer choice.

**The calculator schema says nothing about supported syntax.** Its `description` is `""`, and so is the `description` of its `expression` parameter. The notebook's own code comments call both unhelpful. Fill them in when adapting the tool.

**Tasks are not overlapping in time.** `run_evaluation` loads tasks with `parse_evaluation_file`, then works through them sequentially, appending the output of `evaluate_single_task(task, tools, i)` to a results list. The `Processing task` messages arrive one by one because each task waits for the previous one to complete.